`external_key.failed` and `external_key.recovered` are a pair of event types in the Claude API's beta webhooks. The first is for an external key that stopped working, and the second is for an external key that works again. Both identify the key with `external_key_id`, an ID of the form `ekey_...`, and both include `organization_id` and the deprecated `id`.

```json
{
  "type": "external_key.failed",
  "external_key_id": "ekey_...",
  "organization_id": "<organization ID>",
  "id": "ekey_..."
}
```